A developer on a plant-nursery ordering site signs in with `ant auth login` and expects the Anthropic CLI, `ant`, to use that saved login. Inside the project's dev container, which exports `ANTHROPIC_BEDROCK_REGION`, the CLI selects Amazon Bedrock instead.

The active or default profile on disk is the last fallback in the CLI's credential order, where the first match wins. Everything else is checked earlier: an API key, an auth token, a profile named by `--profile` or `ANTHROPIC_PROFILE`, Workload Identity Federation env vars, and the platform settings for Google Cloud, AWS, Microsoft Foundry and Amazon Bedrock. From `ant` 2.15.0, `ANTHROPIC_BEDROCK_REGION` counts as a Bedrock match, so the saved profile is never reached.

He can unset that variable, or name the profile with `--profile` or `ANTHROPIC_PROFILE`, which ranks it above the platform steps. Running `ant auth status` shows which credential source and profile won.